An operations manager at a furniture retailer wants her team's AI agent to answer questions from the company's data warehouse. She does not want to switch on connections to a dozen other tools that nobody there uses.

Anthropic's claude-tag-plugins repository suits this. It holds plugins for @claude that connect the agent to common SaaS services. Each service is its own plugin, so a workspace can connect exactly the services it uses.

She needs the bigquery plugin, which covers running SQL, listing datasets and tables, fetching schemas and managing jobs. The plugin includes a skill named bigquery-api. That skill's reference file, found at `bigquery/skills/bigquery-api/references/api.md`, documents the endpoints of the BigQuery REST API, including jobs, query job configuration, datasets and tables.